Warnings about system tables may appear near the end of a Kubernetes database swap for self-hosted Claude Managed Agents, and they are safe to disregard. They come from rebuilding PostgreSQL's query-planning statistics, which you do once the restored database has taken the current name. The statement is `ANALYZE;`, issued on `<database>` under the login `<role>`. A Docker Compose stack gets the same result through the `postgres` container:

```bash
docker compose exec -T postgres sh -c 'psql -U "$POSTGRES_USER" -d "$POSTGRES_DB" -c ANALYZE'
```